An HTTP `DELETE` sent from an MCP client to a Streamable HTTP server is how a legacy session ends. In the era before the 2026-07-28 revision of the Model Context Protocol, a server may assign the connection a session id, and the client uses the `DELETE` to tear that session down. The id that the server assigns travels in the `Mcp-Session-Id` header. When inspecting a server with the MCP Inspector, this exchange belongs to legacy connections only, since the modern era has no sessions.